`claude-lock.json` belongs in the repository together with the `agents/` and `environments/` directories when Claude API agents and environments are managed with the Anthropic CLI (`ant`). These resources are relatively static, so they are kept as files. A developer or a CI job syncs them with one command:

```sh
ant apply
```

Inspection and debugging of the same resources happen from a terminal.